What a clinic student sees after drafting depends on how the professor supervises. The message "queued for [Professor]" means the clinic runs a formal queue and the draft has been placed in it. "CHECK WITH [PROFESSOR] BEFORE FILING" appears under configurable flags when the document type is a trigger, which is usually true of court filings. With lighter-touch supervision there is only the standard safeguard label and no extra gate, though the professor still receives court filings before they are filed. This routing is set out in the `/legal-clinic:draft` skill of Anthropic's claude-for-legal repository.